# Decision guide: webhooks or WebSockets for server-side Zoom events

The Zoom plugin for Claude, found under `partner-built/zoom-plugin` in `anthropics/knowledge-work-plugins`, describes two server-side ways to pair meeting lookups with live events in its guide "Retrieve Meeting Details and Subscribe to Events."

**Pattern 1, REST API + Webhooks,** uses the skills `zoom-rest-api` and then `webhooks`. Zoom delivers each event as an HTTP request to an endpoint that you run. The guide's implementation is a Node.js server built on `express`, `axios` and `crypto`, running on port 3000, with `GET /api/meetings/:meetingId` for fetching and tracking a meeting and `POST /webhooks/zoom` for receiving events. The guide suggests this pattern for backend processing of meeting lifecycle events, attendance tracking, post-meeting workflows and recording download automation.

**Pattern 2, REST API + WebSockets,** uses `zoom-rest-api` and then `zoom-websockets`, and is aimed at low-latency events. According to the guide, choose it when:

- you need lower latency than webhooks give;
- you work in a security-sensitive industry and want no exposed endpoint;
- communication has to run in both directions;
- you are building real-time dashboards or live monitoring.

**What does not change.** Both subscription types are account-level, so events arrive for every meeting in the account and your code must filter by meeting ID. In the Pattern 1 code that filter is flagged as critical: the handler computes `String(payload.object.id)`, checks it against `trackedMeetings` (the Set of meetings being followed), and replies with HTTP 200 without processing the event when there is no match.